**I'm a postdoc in a genomics lab and heard Anthropic gives scientists free access to Claude. What is that exactly?**

You're thinking of Anthropic's AI for Science Program. It gives free API credits to researchers in academia and at nonprofit organizations whose projects are high-impact and fall within scientific topics Anthropic considers high priority. Biology and life sciences applications get particular attention, so a genomics project sits close to the program's focus. The benefit comes as credits for calling Claude through the API, so it suits work where your code or pipeline sends requests to the model. You have to apply and be approved before any credits are granted.